Cranes at a container terminal report their status to an internal server, and planners want Claude to query it. The developer has two questions: which side opens the connection, and could someone else start the same connector software and collect the terminal's traffic?

An MCP tunnel in Claude Enterprise handles this on the second of three hops. After a member's app reaches Anthropic, the request crosses Anthropic's content delivery network (CDN) and arrives at your proxy through the tunnel client's connection. That connection is outbound TLS from the tunnel client.

A connect token authenticates the connection, so clients without a valid token can't receive your tunnel's requests. The token needs guarding: someone who steals it can divert requests to their own tunnel client, and those requests can fail, although the token alone doesn't let them read the contents.